**What if someone deletes the KMS key?**

*Suppose a cleanup script removes the AWS KMS key we attached to a Claude Platform on AWS workspace. Anthropic support could still restore our data, right?*

No. With customer-managed encryption keys (CMEK) on Claude Platform on AWS, deleting an attached key leaves Anthropic unable to recover the data that the key protects. Creating a new key afterwards doesn't get you around this, since an attached key can't be replaced or removed from its workspace. The key lives in your own AWS account, the one that hosts your organization, so make sure that your cleanup script leaves it alone.